Suppose a button component in a synced React design system needs adjusting, and its page on claude.ai will not accept edits. That is expected, because syncing from Claude Code leaves the Design System artifact's page read-only. Make the adjustment to the component's code in the repository, and run `/design-sync` a second time so the artifact picks it up.